**How to recalculate spreadsheet formulas with the xlsx skill's `recalc.py`**

These steps apply to the Excel demo agent in the `excel-demo/agent` folder of the anthropics/claude-agent-sdk-demos repository. Its xlsx skill ships a Python script, `recalc.py`, that recalculates formulas by using LibreOffice.

**Step 1. Activate the Python environment.** The agent's virtual environment has to be activated before you use it. Run this command from the agent folder:

```bash
source .venv/bin/activate
```

**Step 2. Run the script on your file.** The first argument is the spreadsheet. A second argument, a timeout in seconds, is optional.

```bash
python .claude/skills/xlsx/recalc.py <excel_file> [timeout_seconds]
```

With a file name and a 30-second timeout filled in, the command looks like this:

```bash
python .claude/skills/xlsx/recalc.py Budget_Tracker.csv 30
```

The first time that `recalc.py` runs, it configures LibreOffice automatically.

**Step 3. Read the result.** The script recalculates every formula in the file and then checks for errors. Two examples are #REF!, the spreadsheet error for an invalid cell reference, and #DIV/0!, the error for division by zero. The details of the errors come back as JSON, so look through that output to see what needs to be fixed in the spreadsheet.

**Step 4. Leave the environment.** When you have finished, switch the virtual environment off:

```bash
deactivate
```